**The `--agents` flag in Claude Code 2.1.281**

`--agents` is the Claude Code command-line flag that passes agent definitions as JSON. Version 2.1.281, released September 23, 2026, widened what the flag accepted. Inline JSON still worked, and the flag could now also take the path to a JSON file. The file-path form was tied to one condition: it worked with `-p`. The same release also let an agent have an empty `prompt`.

```bash
claude -p --agents agents.json
```

Here `agents.json` stands for a file holding the JSON that would otherwise be written inline.